**The four management methods of the Claude Files API in TypeScript**

The Claude Files API stores files so that Messages API requests can refer to them by `file_id`, which avoids uploading the same content for every call. Once files exist, the Anthropic TypeScript SDK manages them through four methods on `client.files`:

| Method | Purpose |
|---|---|
| `list()` | Enumerates the files |
| `retrieveMetadata(fileId)` | Reads the metadata of one file |
| `delete(fileId)` | Removes a file |
| `download(fileId)` | Fetches a file's content |

Three of the four act on a single file. `retrieveMetadata`, `delete` and `download` each take the file ID as a positional string argument, such as `"file_011CNha8iCJcU1wXNR6q4V8w"`. The file ID is the `id` value on the object that an upload returns, and the same `id` field appears on each file that `list()` yields.

None of these calls needs a beta header. The Files API is out of beta, so the methods are called on `client.files`, and this usage requires SDK version 0.119.0 or later.

```typescript
import Anthropic from "@anthropic-ai/sdk";

const client = new Anthropic();

const meta = await client.files.retrieveMetadata("file_011CNha8iCJcU1wXNR6q4V8w");
console.log(meta.filename, meta.size_bytes);
```

Billing depends on what happens to the file. Operations such as upload, list and delete are free. Charges arise when file content is used in a message, and that content is billed as input tokens. The Files API is not available on Amazon Bedrock or Google Vertex AI.